# Errata for an internal wiki page on compaction and preserved thinking

An internal summary of Claude's compaction and preserved thinking beta (Messages API) contained four wrong statements. The feature lets the API replace older messages with a summary while thinking blocks in the turns kept afterward can stay valid. Corrections follow.

**Wrong: "Microsoft Foundry supports nine models."**
Foundry has two lists, one per hosting option. Microsoft Foundry (hosted on Anthropic) has the same nine models as the Claude API. Microsoft Foundry (hosted on Azure) has Claude Opus 5.5, Claude Sonnet 5.6, Claude Sonnet 5.5 and Claude Haiku 5.5, and nothing more.

**Wrong: "Google Cloud trails the Claude API by a few models."**
Claude Models on Google Cloud (Google managed) trails by none. Both list Claude Fable 5.2, Claude Mythos 5.2, Claude Fable 5.1, Claude Mythos 5.1, Claude Opus 5.6, Claude Opus 5.5, Claude Sonnet 5.6, Claude Sonnet 5.5 and Claude Haiku 5.5.

**Wrong: "Mythos is available for this on Claude Platform on AWS."**
Claude Mythos 5.2 and Claude Mythos 5.1 appear on neither AWS route, meaning neither Claude Platform on AWS nor Amazon Bedrock, and they do not appear on Azure-hosted Foundry. A Mythos workload that needs the feature goes through the Claude API, Claude Models on Google Cloud (Google managed) or Microsoft Foundry (hosted on Anthropic).

**Wrong: "Claude Sonnet 5.6 is missing from both four-model platforms."**
It is missing from one of them, Amazon Bedrock. Azure-hosted Foundry lists it, as does every other platform. Claude Sonnet 5.5 has no gaps at all.